**Which `tool_choice` types does Claude Sonnet 5.6 refuse, and on which endpoints? I'm auditing several services before we migrate.**

Search for the types `any` and `tool`, the two forms of forced tool use. Claude Sonnet 5.6 rejects both with a 400 error on Messages API requests and on the token counting endpoint:

```text
tool_choice: type "tool" and "any" are not supported for this model.
```

The field is spelled `tool_choice` in the request body, `toolChoice` in the Java and PHP SDKs, and `ToolChoice` in the C# and Go SDKs, so search for each spelling that your services use. This is a breaking change for code coming from Claude Sonnet 5, Sonnet 4.6, Sonnet 4.5, Sonnet 4, Haiku 5.5 or Haiku 4.5.